Headcount says that forty people use Claude on their laptops, but the adoption report that a software vendor's IT developer generates finds sessions for far fewer. Pagination checks out, so she looks at organization settings next.

Two settings remove local sessions, those on users' machines, from the Compliance API. Any local session for which zero data retention is in effect is not included. Separately, in an organization with HIPAA readiness enabled, local sessions are left out when they come from products other than Cowork and Claude Code.

The HIPAA readiness setting also shortens the horizon: local session transcripts in such organizations are retained for 30 days. The default elsewhere is 6 years, or the organization's custom conversation retention period when a finite one is set. Her report should note which of these settings apply, because the session list will undercount actual use wherever they do.